**How to get a Flutter project ready for the Zoom Video SDK on Windows**

These steps follow the Flutter setup guide in the Video SDK skill of the Zoom plugin, a partner-built Claude plugin in Anthropic's knowledge-work-plugins repository on GitHub.

**Step 1. Install Flutter and confirm that it works.** The guide puts this ahead of any SDK wiring. Clone the stable branch, then run the version check and the verbose doctor check. The path below is the guide's example install location.

```bash
git clone https://github.com/flutter/flutter.git -b stable --depth 1 C:\users\dreamtcs\tools\flutter

C:\users\dreamtcs\tools\flutter\bin\flutter.bat --version
C:\users\dreamtcs\tools\flutter\bin\flutter.bat doctor -v
```

In a shell where Flutter is missing from PATH, type the full `flutter.bat` path for every command, including the ones in later steps.

**Step 2. Check the three core prerequisites.** The Flutter and Dart toolchain must be compatible with the version of the wrapper, meaning the Flutter package for the SDK. The native iOS and Android setup must match what the package expects. A backend service must exist to generate Video SDK JWTs (JSON Web Tokens).

**Step 3. Add the package.** Its name is `flutter_zoom_videosdk`. Replace `<version>` with the version you are using, then fetch it.

```yaml
dependencies:
  flutter_zoom_videosdk: ^<version>
```

```bash
flutter pub get
```

**Step 4. Initialize the SDK in Dart.** Create a `ZoomVideoSdk` object and await its `initSdk` method. The method takes an `InitConfig`, which here sets the domain to `zoom.us` and turns logging on.

```dart
final zoom = ZoomVideoSdk();
await zoom.initSdk(InitConfig(
  domain: 'zoom.us',
  enableLog: true,
));
```